The browser in the partner-built Zoom plugin's Pattern 3 example (anthropics/knowledge-work-plugins) gets its join credentials from one backend call, which returns `meetingNumber`, `password`, `signature`, `sdkKey` and `topic`. Behind that call, the server looks up the meeting through the Zoom API and generates the Meeting SDK signature, using a `role` query parameter whose default is 0. The route that does this work is `GET /api/meetings/:meetingId/join`, and the frontend reaches it as follows.

```javascript
async function getMeetingCredentials(meetingId) {
  const response = await fetch(`/api/meetings/${meetingId}/join`);
  return response.json();
}
```